**The `text` block as the carrier for converted .docx and .xlsx content**

A `text` content block can hold a file's contents along with the instruction. This is how a Claude Messages API request includes file types that the `document` block doesn't support, such as .docx and .xlsx: convert the file to plain text first, then put that text in the message. The Python SDK code below starts from the converted file.

```python
client = anthropic.Anthropic()

with open("document.txt") as f:
    text_content = f.read()

response = client.messages.create(
    model="claude-opus-5-6",
    max_tokens=1024,
    messages=[
        {
            "role": "user",
            "content": [
                {
                    "type": "text",
                    "text": f"Here's the document content:\n\n{text_content}\n\nPlease summarize this document.",
                }
            ],
        }
    ],
)
```

A .docx file containing images should be converted to PDF instead.